**Choosing where an EFS encryption key lives**

Data residency rules decide the location of a platform's own encryption key for Enterprise Frontier Safeguards (EFS, beta) on Google Cloud. An EFS region is a group of endpoints (`us`, `eu`, or `global`), and a single key can serve more than one of them. Once the location is picked, pass it as `LOCATION` to two Cloud KMS commands, one for the key ring and one for the key:

```bash
gcloud kms keyrings create KEY_RING --project=KEY_PROJECT_ID --location=LOCATION

gcloud kms keys create KEY --project=KEY_PROJECT_ID --keyring=KEY_RING \
  --location=LOCATION --purpose=encryption --protection-level=hsm
```